An infrastructure architect at a bank notices that an AI serving every visitor would keep working out the same account rules and product details over and over, once per visit. Netomi's answer is primed reasoning, the third of three technologies behind its Agentic Digital Experience (ADX) product, which adapts a brand's website to each customer in real time. Primed reasoning works through much of a brand's complexity ahead of time. Its conclusions are then stored in Netomi's digital world model, a structured graph of the brand's products, content, policies, and actions and how they relate. Puneet Mehta, Netomi's Founder and CEO, explains the logic with a question: "Much of what a model needs to understand about a brand stays the same from one customer to the next, so why reason through it billions of times?"